**Decision guide: steps or a goal for Claude Fable 5 in Claude Cowork?**

Anthropic says Claude Fable 5 needs far fewer intermediate prompts than users may be accustomed to writing, so complete jobs can be delegated in Claude Cowork, its agentic AI system for knowledge work. These questions follow the advice in Josefina Albert's Anthropic article of July 16, 2026.

**Does the process itself matter?** Write out the steps. A metric that has to be calculated exactly the same way each time is Anthropic's example.

**Is the outcome what counts?** Describe the goal. A step-by-step prompt can confine Claude to the steps you thought of, while a goal leaves room for it to find a better path.

**Has your team's method been captured as a skill?** A skill teaches Claude a team procedure, such as building a report, formatting a deck or running an analysis. Asking it to "put together the quarterly review the way we always do it" is enough, because Claude Fable 5, in Anthropic's account, selects the right skills at the right moment without being told which or in what order.

**Are there limits on the result?** State them, as in "keep it under two pages and use plain language," but add who the work is for, when it is due and what it must accomplish. Constraints mark what to avoid, and context guides choices that the constraints did not foresee.

**Is the work messy, unclear, or likely to take hours or days?** Anthropic recommends bringing it anyway. Choose an outcome you are responsible for, say how you would judge it, and let Claude propose the steps.

**Are you unsure how much to hand over?** Begin with work you can verify, such as a first draft of your team's plan for next quarter, and delegate bigger jobs as results prove reliable.